**Compaction probes in Python**

Compaction probes are a simple test from the Claude Cookbook (March 20, 2026) for the summaries produced by the Claude API's beta `compact_20260112` context edit. Each probe is a `(question, answer_key, expected_survive)` tuple, and the set mixes high-level facts with obscure specifics. A case-insensitive substring check decides whether a probe survived, and survivors are counted per group. Here `COMPACTION_PROBES` is the list of tuples and `summary_text` is the compaction summary.

```python
results = []
for question, answer_key, expected_survive in COMPACTION_PROBES:
    survived = answer_key.lower() in summary_text.lower()
    results.append((question, answer_key, expected_survive, survived))

hl_survived = sum(1 for _, _, e, s in results if e and s)
ob_survived = sum(1 for _, _, e, s in results if not e and s)
```